While cleaning up an old file share, Yuki, a DevOps engineer, finds a setup script and a copied `configLibrary/` directory from an early Claude Desktop pilot on third-party inference. She wonders whether the API key inside is readable.

The answer depends on the app version. Before Claude Desktop 4.4212.0, the files in `configLibrary/` held the API key unencrypted, so a copy from such a version exposes it. From 4.4212.0 on, where the app can use the device's secure storage, the key is encrypted for the OS user account that saved it, and another device or account shows **Claude can’t read your saved key**. Copying the directory is not the way to set up a device. Without MDM (mobile device management), Yuki exports **JSON config** from the in-app configuration window, a file that holds the key in plain text.